**Can the agent's final files go to a directory outside the worker's working directory? We use the `ant` CLI worker.**

That arrangement is available only with an SDK worker. For self-hosted sandboxes in Claude Managed Agents (beta), you gather final deliverables by writing a directory's full path into the agent's system prompt, and the directory has to be one that the worker's file tools can write to.

With the CLI worker, pick a location inside the working directory: `/workspace/outputs`, for instance, when the working directory is `/workspace`. An SDK worker can use that too, or a directory anywhere else, provided you add it to `allowed_roots` in Python, `allowedRoots` in TypeScript, or `AllowedRoots` in Go.